`label` is an optional field on the `claude_code_runner_pool_secret_minted` activity in the Compliance API feed (`GET /v1/compliance/activities`). That activity records the minting of a registration key, the key runners present to join a self-hosted Claude Code runner pool, and `label` is the label the key was minted with. The key minted automatically when a pool is created carries the label "Initial key".